**I've got a fun idea for a birthday tune but no recording of anything. Going by the name, I assume the Song Generator plugin from MegaScenes will write and sing a song if I describe it to Claude. Is that right?**

No. Despite the name, MegaScenes describes Song Generator as a vocal arranger, and its Claude marketplace listing says plainly that it does not create speech or music from a prompt. It works with audio you already have: your own voice recording and your accompaniment audio. The plugin mixes the two, adjusts levels, and saves the result in your MegaScenes library. For your birthday tune, you would need to record yourself singing and have a backing track before Song Generator could produce the mix.